A logistics company keeps a file of GitHub repository names and runs a script that grants Claude access to them. After the routing team gives its repository a new name, the script starts failing with `400` and this message:

```text
an entry is a repository's former name; `details.current_names` gives the entry to send
```

This is `repository_renamed` from the Claude Tag API, which is in beta and available only to Claude Enterprise organizations. The script updates a Bundle, the object that holds Claude's repositories, plugins and credentials. One added entry, meaning an entry that isn't in the same list in a current read, is the old name of a renamed repository.

Nobody has to search GitHub for the new name, because the response supplies it in `error.details.current_names`. The script should swap the old entry for that name and send the list again.